The Trend Analysis Framework in the competitive-brief skill of Anthropic's product-management plugin puts six questions to every market trend identified. What is changing? Why now, whether technology, regulation, behavior or economics is driving it? Who is affected, in terms of customer segments or market categories? What is the timeline: now, in 1-2 years, or 3-5 years? What is the implication for our product strategy? What are competitors doing in response?